# How Threads Talk to Each Other

Agents in a Claude Managed Agents multiagent session (a beta feature) share a container and filesystem, but each keeps a separate conversation history in its own thread. Messages between threads are reported by two events.

`agent.thread_message_sent` records an outgoing message. Its payload names the destination in `to_session_thread_id` and `to_agent_name` and holds the message in `content`. `agent.thread_message_received` records an incoming message, naming the origin in `from_session_thread_id` and `from_agent_name`, again with `content`.

"Outgoing" and "incoming" are judged from the thread whose stream carries the event, much as one letter is outgoing mail for its writer and incoming mail for its reader. The coordinator has no privileged viewpoint. What each event means therefore depends on the stream:

| Stream being read | `agent.thread_message_sent` | `agent.thread_message_received` |
|---|---|---|
| Primary (the coordinator's) | The coordinator sent a task or follow-up to an agent | An agent sent a report or question to the coordinator |
| A child's own | The child sent a message, such as its reply to the coordinator | A message reached the child, such as its delegated task |

Two cautions follow. On a child stream, `agent.thread_message_received` cannot be read as "a subagent finished", since it may mark the arrival of the work. On the primary stream, the same event may carry a question instead of a report.

These events also matter for live previews, the text deltas requested with `event_deltas[]`. A subagent's reply to its coordinator travels as `agent.thread_message_sent`, and that reply is never previewed. A worker that only reports back produces no deltas, however correct the opt-in. It produces them only if its prompt has it write the answer as a plain assistant message in its own thread before reporting.